**Multi-page, complex PDFs and Claude on Amazon Bedrock**

A PDF of the Earth Wikipedia article spans multiple pages and mixes complex layouts, images, and structured information. A Claude Academy demonstration sent that file to Claude on Amazon Bedrock, and the model returned a successful summary of the article. Documents of this kind are within reach of Claude's PDF support, in which the whole PDF content is analyzed to produce the response.